Miriam runs IT for a logistics company on a Claude Enterprise plan. Every quarter she emails team leads to ask which of their shared Claude chat projects are still in use, and half of them never reply. She wants real numbers instead of a survey.

The Claude API offers this through Get Chat Project Usage, a beta organization analytics endpoint. It is called with `GET https://api.anthropic.com/v1/organizations/analytics/apps/chat/projects` and returns activity metrics for each project in the organization, sorted by project ID.

Two conditions apply. The organization must be on a Claude Enterprise plan, and the API key must have the `read:analytics` scope, a permission attached to the key. Miriam can pass `date` in YYYY-MM-DD format (UTC) for one day, or `starting_date` for a range. Data is typically available with a 1-day lag and goes back no earlier than 2026-01-01.